`client.Beta.Files` and `client.Files` do different jobs when C# code retrieves the files of a Claude Managed Agents session (beta). The first lists them, through `List` with `ScopeID` and `Betas`. The second fetches each one, through `Download(file.ID)`. The download's content comes out of `ReadAsStream()`, which is awaited, and `CopyToAsync` writes it to a local file.

```csharp
var files = await client.Beta.Files.List(new() { ScopeID = session.ID, Betas = ["managed-agents-2026-04-01"] });
await foreach (var file in files.Paginate())
{
    if (file.Downloadable != true) continue;
    using var download = await client.Files.Download(file.ID);
    await using var target = File.Create(Path.Combine("session_files", file.ID));
    await (await download.ReadAsStream()).CopyToAsync(target);
}
```

The `session_files` folder must already exist.